`@Claude` is the mention that starts a working session in Claude Tag, the product that puts Claude inside a team's Slack channels. Type it in a Slack message and say what you need in that same message. The need can be a question to answer, a task to run, or a problem to dig into. Starting a session is open to anyone in the channel.

```
@Claude where are we on launch prep? Pull together what's still open from this channel.
```